**From a laptop trial to a shared server: the alert link in self-hosted Claude Managed Agents**

An engineer trying self-hosted Claude Managed Agents on her own machine wants the risk detection alerts, which report new high-risk sessions and paused agents, to include a link. That link comes from `console.url` (`CMA_CONSOLE__URL`), the address where people open the console on the server. The setting has no default, and alerts sent without it contain no link. For her trial she writes this in the settings file:

```yaml
console:
  url: http://localhost
```

Plain `http` is fine here, because it works for `localhost` and for loopback addresses.

When the team moves to a shared server, her first draft swaps in the new name and gives `http://cma.example.com`. That breaks the rule, since any other host needs `https`. A colleague suggests `https://cma.example.com/console`, which fails on a different count: the value can't have a path. The version that meets both conditions, along with the team's mail settings, is this:

```yaml
mail:
  host: smtp.example.com
  from: cma-server@example.com
  recipients:
    - alerts@example.com
    - oncall@example.com
console:
  url: https://cma.example.com
```

The audience has grown as well. `mail.recipients` (`CMA_MAIL__RECIPIENTS`) is required and has no default, and every alert goes to every address in it, so both mailboxes above get the same emails and each recipient sees the other. Entries are bare addresses. `On call <oncall@example.com>` would have to lose its display name before going in the list.

If the settings file already has a `console` section, `url` is added to that one, because the server doesn't start with two `console` sections.